A freight broker's stack is mixed: quoting is in Go, the customer portal in PHP, billing in C#, and operations staff prefer the terminal. Each group needs to register a saved assistant configuration with Anthropic, and the Python snippet circulating in chat doesn't match their languages.

Claude Managed Agents (beta, header `managed-agents-2026-04-01`) calls that configuration an agent, which the server persists and versions. The creating call is spelled differently per client:

| Client | Call |
| --- | --- |
| Go | `client.Beta.Agents.New(...)` |
| PHP | `$client->beta->agents->create(...)` |
| C# | `client.Beta.Agents.Create(...)` |
| CLI | `ant beta:agents create` |
| curl | `POST /v1/agents` |
| Java, Rust | `client.beta().agents().create(...)` |
| Python | `client.beta.agents.create(...)` |

Go uses `New` where C# uses `Create`. An agent is created once and reused across sessions, unlike the Claude Agent SDK's per-run `ClaudeAgentOptions(...)`. On Amazon Bedrock, consult Claude Managed Agents for Amazon Bedrock before starting.